# The `down` line in morning-plant-pulse

The morning-plant-pulse skill, part of Anthropic's Claude for Manufacturing plugin, runs a Python engine called `pulse_compute.py` over a plant's export folder. One of its outputs, `pulse_model.json`, has a `lockout` section that leads the Operations page and the reply on every run. The section's lockout list is built by searching records for words such as *seized*. Plant records are worded too inconsistently for a word search to be relied on, so the engine adds a second line, `down`, which names every other machine that is down, whatever its records say.

Three kinds of evidence put a machine on that line.

1. **An open stop in the newest export.** The machine stays until it reports good output 7 or more days later.
2. **An open repair order in the newest export.** The machine stays until it reports good output two or more days later. A machine with no output rows stays for 30 days.
3. **A stop of an hour or more, an older stop with no end, or an open diagnosis in the last 7 days.** These count while the machine has made nothing since and other machines have. For a machine with no output rows, only last night's records count.

The word "open" has two special readings. Some systems close every stop at the end of a shift, so the engine treats last night's final stop as open when its end time can be read and it ran an hour or more on one machine alone. A stop whose end lies more than a year ahead is also open, even when several machines share it.